An **Update available** notice after a background check, with update traffic going through the app's proxy settings, was how a Mac copy behaved in a browser tab. Updates that downloaded on their own and installed at quit, relying on the macOS network-settings proxy and macOS-trusted certificates, were how a copy behaved in its own window. These were the two update paths of the Claude Science desktop app, which has closed; Claude Science is now in Claude.